**The Plugins & skills page**

**Plugins & skills** is a single page that appears in the settings of some Claude organizations. If a Team or Enterprise organization has it, an Owner gives a member's skill or plugin to everyone through three tabs. **Policy** is for checking the **Publishing** setting, **Requests** is for approving the member's request when review is required, and **Inventory** is for finding the published copy. The access choices there are **Installed by default** or **Required**.